An engineer at a regional soccer league moves to a new laptop, copying over only the `.tf` file that built the Amazon S3 bucket for the league's Claude fixtures assistant. The next apply fails at the bucket.

That file sets up customer-owned storage for Enterprise Frontier Safeguards (EFS, in beta), which keeps Sealed Safety Data in your own bucket. It has no backend block, so Terraform stores its state in the folder, and the state stayed on the old machine. Applies keep failing at the bucket until she does one of two things: restore the state, or run `terraform import` for the resources.

To avoid a repeat, she should preserve the whole folder, including these items:

```text
terraform.tfstate
.terraform/
.terraform.lock.hcl
```